One codebase that writes storm alerts for farmers must run on a laptop, in a GKE cluster and on a rented server. Its author has begun writing separate login code for each place.

That code isn't needed with Claude Models on Google Cloud (Anthropic managed). The SDK client gets its access token from Application Default Credentials (ADC), and any credential source that ADC supports works:

- **Laptop:** run `gcloud auth application-default login`.
- **Google Cloud workloads**, such as Compute Engine, GKE or Cloud Run: the client automatically uses the service account attached to the workload.
- **A service account key file:** set `GOOGLE_APPLICATION_CREDENTIALS` to its path.
- **Workload Identity Federation and service account impersonation:** configure them as for any Google Cloud API.

The Python constructor stays the same everywhere:

```python
from anthropic import AnthropicGoogleCloud

client = AnthropicGoogleCloud()
```